# Simple Receiver or Full Chatbot: Two Starting Points for Zoom Team Chat

The partner-built Zoom plugin in Anthropic's knowledge-work-plugins GitHub repository is a Claude plugin for planning, building and debugging Zoom integrations. Its Team Chat skill contains a reference file, `sample-comparison.md`, meant to be read before a developer builds an integration of their own. The file is a quick matrix for picking a Team Chat or chatbot "sample shape", meaning the type of example project to start from. Four shapes appear in it: the minimal webhook bot, the full chatbot sample, the LLM-enhanced bot and the multi-language sample. For each one the matrix says when it fits best, what its strengths are and what to watch out for.

The first two shapes differ mainly in scope. A minimal webhook bot is a simple receiver of events, and the matrix recommends it when the goal is to validate event flow quickly. It has the fastest setup, and its signature verification is easy to review. The weakness is storage, since such a bot usually holds its state only in memory.

A full chatbot sample covers more ground. The matrix points to it when slash commands, cards and bot responses are all needed together, and credits it with showing the chat lifecycle end to end. That breadth has a cost, which the matrix describes as "More moving parts than a simple receiver".

In short, a developer who only wants to confirm that events flow is directed to the smaller shape, while one who needs commands, cards and replies working in combination is directed to the larger one.